A systems lead at a plant running Infor M3 asks how setup differs from the NetSuite path. Claude for Manufacturing onboarding tries each call listed in `shared/erp-connectors.md` once, with a narrow filter, and marks it "answers", "empty" or "fails". A reply of "Record does not exist" counts as empty; a failed call is reported with its error and marked "not checked". Company and division come from `MNS150MI_GetUserData_CurrentUser`. The user is asked which facilities and warehouses are this plant, with the user's defaults proposed but never assumed, and which items are its parts. Work orders are recorded as "ERP" when `PMS100MI_SearchMO` returns the facility's manufacturing orders, and as "MES only" (taken from the manufacturing execution system) otherwise.